A single MakeBox plan is enough for every MakeBox tool and every MakeBox plugin for GoHighLevel, so the coverage extends past any one plugin. That statement about coverage appears in the Claude marketplace listing for Workflow Builder for GoHighLevel, a plugin that explains, checks and builds GoHighLevel workflows and also gives users the full set of MakeBox tools for GoHighLevel.